Averaging the spend of an interactive path with that of a nightly job yields a cost-per-task figure that carries no meaning, and a shared Claude API key does not make the two one workload. For that reason Claude API cost optimization profiles each workload separately, ranks levers for each, and validates changes on each. These separately measured workloads are called traffic classes, and `/claude-api cost-optimize` notes them while setting the scope in Step 0.